**`read_resource` in a Python MCP client**

`read_resource` is the async function that a Python client for the Model Context Protocol (MCP) implements to fetch a resource, which is data exposed by an MCP server. It takes one parameter, `uri`, a string identifying which resource to fetch. The function wraps the string in `AnyUrl`, awaits the session's own `read_resource` call, and takes the first entry of the result's `contents` list.

```python
async def read_resource(self, uri: str) -> Any:
    result = await self.session().read_resource(AnyUrl(uri))
    resource = result.contents[0]
```